**I lost my storage ID. Can I just register the bucket again?**

*My script created the record for our S3 bucket but never saved the output. I figured rerunning it would give me an ID.*

Rerunning won't work, since Anthropic refuses to register the same bucket twice. Look up the registration you already have by listing your External Storage, the records Anthropic keeps of your buckets for Enterprise Frontier Safeguards customer-owned storage (in beta):

```
GET /v1/organizations/external_storage
```

The ID you want starts with `estrg_`. With cURL, send an `org:admin` access token in the `authorization: Bearer` header, along with `anthropic-version: 2026-10-21` and `anthropic-beta: efs-2026-10-01`.